**Installing dependencies for the content policy enforcement cookbook**

The content policy enforcement cookbook lives in Anthropic's claude-cookbooks GitHub repository under `capabilities/content_moderation`. It shows how to turn a written content policy into rules a program can enforce. Its dependencies can be installed in either of two ways. The first is run from the root of the repository:

```bash
uv sync --all-extras
```

The second is for a standalone setup and installs two packages with pip:

```bash
pip install anthropic python-dotenv
```